**One Bitbucket Cloud repository appearing under two URLs**

A dashboard built on Claude Code's OpenTelemetry repository attributes (enabled with `OTEL_METRICS_INCLUDE_REPOSITORY=true`) might list a Bitbucket Cloud repository under an unexpected host and with no provider. Versions earlier than v2.1.335 caused this for remotes on `ssh.bitbucket.org`: they kept that host in `vcs.repository.url.full` and left out `vcs.provider.name`. From v2.1.335, Claude Code reports identical `vcs.*` values whether the `origin` remote points to `bitbucket.org` or to `ssh.bitbucket.org`.